# Decision guide: which Claude Code 2.1.314 control fits the goal

Claude Code 2.1.314 (October 30, 2026) added or changed several controls. Each narrows one thing and has a defined reach.

| Goal | Control | Reach |
|---|---|---|
| Keep file edits inside the working directories | `permissions.blockWritesOutsideWorkingDirectories` | Write, Edit and NotebookEdit, in all permission modes |
| Reserve a Claude apps gateway upstream for some developers | the optional `groups` list on the upstream | routing, failover included |
| Apply a hook to certain Monitor commands | an `if` condition such as `Monitor(tail *)` | the Monitor tool's shell commands |
| Keep Claude in Chrome instructions out of messages in VS Code | `CLAUDE_CODE_DISABLE_CFC_PROMPT` | the instructions only |

Choose `permissions.blockWritesOutsideWorkingDirectories` when you want a refusal that doesn't depend on the mode a user picks. It was added for those three tools, which reject paths beyond the working directories.

Choose `groups` when you administer a gateway and an upstream should serve only members of certain identity provider (IdP) groups. A developer who isn't in a listed group is not sent there, even on failover.

Write a `Monitor(...)` condition the way you would write a Bash one. The release changed `Monitor(tail *)` to match Monitor's shell commands just as `Bash(tail *)` matches the Bash tool's commands.

Use `CLAUDE_CODE_DISABLE_CFC_PROMPT` if the instructions are what you want gone. Version 2.1.314 changed the variable so that it also keeps the VS Code extension from adding them. It is the wrong choice for turning off browser access, because the browser tools stay available.